If a Claude Enterprise organization has 200 assigned seats and 50 daily active users, dividing 50 by `assigned_seat_count` and multiplying by 100 gives 25 percent for that day. The same division with weekly active users (7-day rolling window) or monthly active users (30-day rolling window) gives the longer views. Get Activity Summaries (`GET /v1/organizations/analytics/summaries` in the Claude API, `read:analytics` scope) returns these percentages as `daily_adoption_rate`, `weekly_adoption_rate` and `monthly_adoption_rate`, except on RBAC-group-scoped responses, where they are null.